**Claude Sonnet 5.5 writes comparison reports for us and has search available, but it seems confident enough to skip it. Any system prompt text that helps?**

Yes. On chat and knowledge-work tasks, Claude Sonnet 5.5 sometimes relies on training knowledge where a search would catch changed details. Since your product gives it a search tool, add this to the system prompt:

```text
Use the search tool to check specifics that may have changed since your training, such as what is allowed, required, or charged, even when you feel confident. For researched work such as a report or a comparison, gather current sources rather than writing from your training knowledge.
```

Before adding it, remove any prompt language that discourages tool use, such as "only use tools when strictly necessary."